**Q: I use lots of skills and suspect one went over the Claude Code hook limit. How do I find out which?**

The limit exists in v2.1.304 or later and is counted per skill source, per session. Repeat the session where the hook didn't fire, with debug logging on:

1. Start a new session from your shell with `claude --debug`. In the Desktop app, type `/debug` first in a new local session instead.
2. Invoke the same skills in the same order, including those Claude invoked. Order matters because the hook and matcher totals build up skill by skill. For any skill you can't type as a command, ask Claude to invoke it.
3. Search the debug log for `registers none of its hooks`.

A line containing that text names the skill that went past the limit.